**MCP mocks in `claude plugin eval`**

Mocks are files that answer a plugin's MCP (Model Context Protocol) tool calls during Claude Code's `claude plugin eval`, and runs use them by default. A `<tool>.md` file under `mocks/<server>/` answers one tool, so a plugin MCP tool that is missing from a run needs such a file. The plugin's real servers can be granted in place of mocks. Personal MCP servers don't load in a run at all. On a machine that has a `managed-mcp.json` file, mocked cases fail, so run the suite on a machine without one.